**Which identifier goes in the URL?**

Tomás is writing a small helper for his newsroom's Claude Managed Agents setup. His notes hold several identifiers: one for the agent, one for the deployment, one for a session and one for a particular execution. He wants to fetch the record of that execution and is unsure which value to supply.

The Claude API's beta Get Deployment Run endpoint takes one path parameter, `deployment_run_id`. It is a string, the unique identifier of the deployment run, which is the record of a single deployment execution. Tomás places it at the end of the path:

```bash
curl https://api.anthropic.com/v1/deployment_runs/$DEPLOYMENT_RUN_ID \
    -H 'anthropic-version: 2026-10-21' \
    -H 'anthropic-beta: managed-agents-2026-04-01' \
    -H "Authorization: Bearer $ANTHROPIC_API_KEY"
```

The other identifiers are not path parameters here. They appear in the sample response instead, as `deployment_id`, `session_id` and the `id` inside the `agent` object.